Which thinking mode applies in Anthropic's reference project for computer use depends on the model chosen. Extended thinking, together with the `str_replace_based_edit_tool`, remains the setup for the older Claude Haiku 4.5, Opus 4, Sonnet 4, Sonnet 4.5 and Opus 4.5. Adaptive thinking, where the model itself decides how much to reason, covers Claude Sonnet 4.6, Opus 4.6 and Opus 4.7 as well as the default Opus 4.8. This split is documented in the README of the Anthropic Computer Use Demo in anthropics/claude-quickstarts.